In auto mode, Claude Code sends classifier requests, and from v2.1.302 onward a user can choose which model those requests go to. The choice is written as a full model ID, for example `claude-sonnet-4-6`, in the environment variable `CLAUDE_CODE_AUTO_MODE_MODEL`. Claude Code disregards the value in certain cases. Under the `env` key of a `settings.json` file, it reads:

```json
{
  "env": {
    "CLAUDE_CODE_AUTO_MODE_MODEL": "claude-sonnet-4-6"
  }
}
```